Professor Okafor supervises a family law clinic and notices that one student labeled a client's contact records with the client's surname, while the deadline file uses a case number. Nobody can tell at a glance that they belong together.

The legal-clinic plugin (Claude for Law School Clinics, in anthropics/claude-for-legal) sets a naming rule for its communication logs. Each log has this location:

```
client-comms/
├── _README.md                     # this file
└── [case-id]/
    └── log.md                     # append-only running log
```

The folder name has to match the ID the case carries elsewhere, such as in the intake record and in the `case_id` field of `deadlines.yaml`. The rule is "One case = one folder." Okafor's student should name the folder with the same case ID that appears in intake and deadlines, and keep exactly one folder for that case.